Visitor kiosks in a botanical garden answer questions about plants through Claude Haiku 4.5. The kiosk software is updated only rarely, so the developer worries after noticing the word "legacy" next to the model's name. Has it been switched off, and how long can the kiosks stay as they are?

Claude Haiku 4.5 has the lifecycle status Active (legacy). It has a successor, Claude Haiku 5.5, yet it remains available. The model was released on October 15, 2025, and its retirement is set for not sooner than October 15, 2026. That date is the earliest point at which retirement could happen, not a fixed shutdown day.

For the garden's next software update, the developer should consider moving the kiosks to Claude Haiku 5.5, the current Haiku model.